**Telling Claude that a tool failed**

A function that Claude requests through the Claude API can hit an error while the developer's code is running it. The tool result block sent back to Claude has a true-or-false flag for reporting this: true marks an error during execution, and false marks a run with no error. That flag is `is_error`. In Python the two values are written as follows:

```python
"is_error": True   # an error occurred during execution
"is_error": False  # the tool ran without error
```